**When a deprovisioned developer's identity leaves a Claude apps gateway**

After a developer is deprovisioned, a Claude apps gateway keeps their spend counters longer than their personal details, by design. The email, display name, and groups (PII) live in `principal_emails` rows, which expire a set number of days after the developer was last seen, 90 by default. Spend counters default to 13 months. The identity period comes from `identity_retention_days` under `admin` in `gateway.yaml`.

```yaml
admin:
  identity_retention_days: 90   # default
  spend_retention_months: 13    # default
```